**`anthropic-efs-user-profile` tag (Azure Key Vault)**

In Azure Key Vault, `anthropic-efs-user-profile` is a tag added by a platform's customer who creates their own key for Enterprise Frontier Safeguards (EFS) on Claude Platform. It is set at the same point as the organization tag and in addition to it. The value is the user profile ID with capitals intact, so `uprof_011CZkZCu8hGbp5mYRQgUmz9` is entered exactly as shown. The customer then sends three values to the platform: the vault URI, the key name and the tenant ID.